An operations director at a marketplace serves two groups, the people who do the work and the people who pay for it, and must decide which gets automated help first.

Lyft faced the same split when it deployed Claude, and it started with drivers, whose needs are complex and varied. Driver onboarding involves region-specific requirements layered on top of platform-wide policies, which Anthropic's case study describes as the kind of nuanced, educational task where Claude excelled. Lyft then expanded to rider support. That second stage went beyond simple questions and answers: the assistant took on charge disputes, ride experiences and other issues that previously required human investigation. The order, then, was drivers first and riders second, and Lyft's Claude-powered assistant now handles support for both groups.